**Claude Managed Agents Memory in the Anthropic Java SDK**

Claude Managed Agents Memory was added to the Anthropic Java SDK as a public beta in version 2.27.0, released on 2026-04-23. A beta header named `agent-memory-2026-07-22` was added later, in version 2.48.0. That second release is dated 2026-07-02, which differs from the date embedded in the header's name.